Inspection, observation, re-performance and inquiry are the testing methods used to find out whether a control really worked as designed across the whole testing period. A conclusion needs large enough samples behind it, and coverage has to span the full period of reliance. In the SOX 404 methodology of the `audit-support` skill, from Anthropic's finance plugin, this is operating effectiveness, which is distinct from design effectiveness, the question of whether the control is properly designed.